A Claude Enterprise group member stops in one of two cases: their personal limit has run out, or all of the shared budgets available to them are exhausted. This rule comes from how pooled budgets work. A pooled budget is a monthly amount shared by a group, and every request a member makes is charged to both that member's own limit and the pool.